`scope` states how far an allow reaches on a Control block with `subtype` `permission_response`, as returned in remote session messages by Anthropic's Compliance API. `once` covers only this call. `session` extends to later calls of the same tool in this session, and `site` to later calls for one website. `always` includes the user's other sessions too, while `other` means more than this call in some different way. On a deny, or when the reach is not known, the field is null. Additional values may appear.